**Q: Is Claude Code still capped at 200 web searches per session? I planned my research runs around that number.**

The figure of 200 is out of date. Claude Code 2.1.359 (January 5, 2027) raised the default limit on WebSearch, Claude Code's web search tool, from 200 to 1,000 calls.

The 1,000 is a default, and you can choose another limit with the environment variable `CLAUDE_CODE_MAX_WEB_SEARCHES_PER_SESSION`. For example, this starts a session with the earlier limit of 200 in a shell that accepts this syntax:

```
CLAUDE_CODE_MAX_WEB_SEARCHES_PER_SESSION=200 claude
```

If you leave the variable unset on 2.1.359, the default of 1,000 WebSearch calls applies.